Saving notes only at the end of a long job leaves everything at risk if the context window resets halfway through. For that reason Claude is instructed to write its status, progress and thoughts to files as the work advances. The instruction's last line reads: "ASSUME INTERRUPTION: Your context window might be reset at any moment, so you risk losing any progress that is not recorded in your memory directory." This wording belongs to the memory protocol, which the Claude API places in the system prompt on its own for any request that enables the memory tool.